**Q: Minimum config to get Claude Agent SDK telemetry flowing? Is it all-or-nothing?**

The minimum is `CLAUDE_CODE_ENABLE_TELEMETRY=1` plus at least one exporter, which is the setting that chooses how a signal gets sent. It isn't all-or-nothing. The Claude Code CLI that the SDK runs exports three independent OpenTelemetry signals, and each has its own enable switch and exporter:

- Metrics use `OTEL_METRICS_EXPORTER`.
- Log events use `OTEL_LOGS_EXPORTER`.
- Traces, which are in beta, use `OTEL_TRACES_EXPORTER` plus `CLAUDE_CODE_ENHANCED_TELEMETRY_BETA=1`.

Turn on only the signals you need. Set each chosen exporter to `otlp` rather than `console` when running through the SDK, and give your collector's address in `OTEL_EXPORTER_OTLP_ENDPOINT`.